**Why a Drive response may be missing fields**

A Google Drive API v3 response contains only a minimal set of fields by default, so a caller who wants more has to name them. For that reason the google-drive-api skill's reference, in the google-drive plugin of anthropics/claude-tag-plugins, recommends that every request list precisely the fields it needs. The wildcard is acceptable while exploring, but the reference rules it out for production loops:

```
fields=*
```

The parameter that controls this selection is `fields=`.